**I'm filling in a comparison sheet of Claude API features. What goes in the ZDR column for Agent Skills?**

Put "not eligible." ZDR stands for zero data retention, and Agent Skills do not qualify for it. Skill data is retained according to standard policy.

If your sheet also has a status column, Agent Skills are listed as stable. Keep the two columns separate in your head, because stable status does not imply ZDR eligibility here. The accurate row reads: Agent Skills, status stable, not eligible for zero data retention, with Skill data retained under the standard policy.